**Q: A colleague told me to click Add > Upload a plugin in Claude's org settings, but I have a Plugins page and no such menu. What do I use?**

Your Claude Team or Enterprise organization has the **Organization settings** layout with a separate **Plugins** page. There, select **Add plugins** and choose:

* **Upload a file**: a plugin zip or a skill file
* **Create a plugin**: a plugin written in the browser
* **Sync from GitHub** or **Sync from GitLab**: a plugin marketplace repository that contains your plugins
* **Browse Anthropic sources**: one of Anthropic's catalogs

For a plugin zip, use **Upload a file**. To add another marketplace in this layout, go to the **Marketplaces** page and select **Add marketplace**.